In a materials science lab, a literature assistant queries several paper databases per question. The team wants to trial Fable and Mythos models and asks which of them can request multiple searches in one reply.

The capability is parallel tool use in the Claude API: Claude may place several `tool_use` blocks, or tool calls, in a single response. The supported Fable models are `claude-fable-5-2`, `claude-fable-5-1` and `claude-fable-5`. The supported Mythos models are `claude-mythos-5-2`, `claude-mythos-5-1`, `claude-mythos-5` and `claude-mythos-preview`.

The lab's existing handling carries over: one `tool_result` per call, all in the next user message. One difference may show in the trial. Claude Fable 5.1 may issue fewer parallel tool calls than earlier models, most noticeably in long agent loops where the next reads are only implied.